A skill is a customization that works as a reuse lever for spend on Claude Enterprise. It loads only when a task calls for it. Compared with a member re-sharing the same prompt every time, a skill is less token-intensive, where tokens are the chunks of text that consumption is measured in, and it is also more consistent.